**Wrong signatures with custom Bedrock credentials in C#**

When Amazon Bedrock requests containing non-ASCII characters get a wrong signature in a C# project with its own `IAnthropicBedrockCredentials`, check whether that code hashes the request body as ASCII text. The body can now hold raw non-ASCII UTF-8 bytes, because most non-ASCII text, along with `+`, `<`, `>`, `&`, `'` and backticks, is no longer written as `\uXXXX` escapes. The JSON is equivalent either way. This behavior came from a performance improvement that cut memory allocation for large image and PDF requests, shipped on 2026-12-09 in Anthropic.Bedrock 1.1.2 of the Anthropic C# SDK.